FreshTrak, Mid-Ohio Food Collective's platform for pantries and food banks, already served 22 food banks when Anthropic's case study was written, and several new ones were in the process of onboarding. Onboarding and training time had fallen by half since the team started building with Claude. The case study gives the reason: state-specific adaptation of the software, which once took months of hand work, now takes days.